**Q: My understanding is that auto-fix and auto-merge in Claude Code on desktop do different jobs, one for failing checks and one for merging. Is that right?**

That's correct. Both are options you enable for pull requests (PRs) on code hosted on GitHub. With auto-fix turned on, Claude automatically attempts to fix any continuous integration (CI) failures that it detects on the PR. With auto-merge turned on, Claude also attempts to merge the PR once all checks pass. Anthropic, which announced both on February 20, 2026, describes each as an attempt: Claude tries to fix the failures and tries to merge, and the merge attempt comes only after every check has passed.